At a manufacturing plant, a few technically curious supervisors have been opening the developer tools in Claude Desktop and installing unpackaged add-ons. Endpoint administrator Gideon wants those options gone from the shop floor computers.

The device key `developerModeEnabled` handles this. A device key is a setting that a device management tool installs on a computer, in a configuration profile on macOS or under `HKEY_LOCAL_MACHINE` in the Windows registry, and it applies whichever account signs in. With `developerModeEnabled` set to `false`, the app's developer tools are unavailable, and so is the option to install an unpacked extension.

This key doesn't disable what the supervisors already added, because unpacked extensions that are already installed keep working. If Gideon wants installed desktop extensions (local MCP servers) to stop loading altogether, he sets `isDesktopExtensionEnabled` to `false`, which also prevents new installs.